`inference_geo` is a Claude API request parameter that works only with Claude 4.6 and later models. With `inference_geo: "us"`, inference is US-only and token prices are multiplied by 1.1. With `inference_geo: "global"`, the default, standard pricing applies. Models earlier than Claude 4.6, such as Claude Opus 4.5, don't support it: a request that includes the parameter returns a 400 error. Those earlier models are always billed at standard prices.